**I assumed one set of scopes would cover the whole Zoom Workforce Management API, so I can pick them once and start coding. Is that right?**

No, that assumption doesn't match how the Zoom plugin's Workforce Management reference, in Anthropic's knowledge-work-plugins repository, describes it. The reference notes that scope names are defined per operation and frequently use granular scope names. Its endpoint tables give the method, path, summary and operation ID for each call, but they do not list scopes. The advice is to check the Zoom API Hub page for the specific operation and confirm the exact scopes before implementation. So if you plan to list forecasts and also create organizational groups, look up each of those operations separately.